A second-grade teacher had tried AI writing tools before and got stiff, awkward notes that she would never send to parents. She also had no interest in learning special tricks for phrasing requests. ClassDojo weighed that same concern when it chose Claude for its teaching tools. Brendan Kereiakes, ClassDojo's Product Lead for Core, Growth & Teacher AI, said in Anthropic's case study that "Many AI models struggle with humor, emotion, and conversation." Claude, he said, consistently produced responses that felt warm, thoughtful and aligned with the way teachers and families naturally communicate. He explained why tone carried so much weight: teachers aren't professional prompt engineers, meaning people skilled at crafting instructions for AI, so they need tools that work intuitively. Tone was one of ClassDojo's three selection factors, alongside accuracy and safety.